Nadia's consultancy opens a new Anthropic workspace for each client project and winds it down when the project ends. Attaching each one to the firm's monitoring setup is a checklist item that people skip, so she is adding the step to a Rust onboarding service.

The Anthropic Rust SDK manages a telemetry destination's workspaces at `client.organization().telemetry_destinations().workspaces()`. When a project starts, her service calls `add(WorkspaceAddParams)`, which sends `POST /v1/organizations/telemetry_destinations/{destination_id}/workspaces/{workspace_id}` and returns `TelemetryDestinationWorkspace`. When it ends, the service calls `remove(WorkspaceRemoveParams)`, which sends `DELETE` on the same path and returns `DeletedTelemetryDestinationWorkspace`. To catch anything skipped, Nadia runs `list(WorkspaceListParams)`, which sends `GET /v1/organizations/telemetry_destinations/{destination_id}/workspaces` and returns `Page<TelemetryDestinationWorkspace>`.

The methods that attach and detach a workspace are named `add` and `remove`, not `create` and `delete`.